Before approving a new dependency, a tech lead named Tomás wants to know how much new API his iOS team must learn. They already use Apple's `LanguageModelSession` with the on-device model.

Claude for Foundation Models, the beta Swift package that adds Claude as a server-side model on iOS, macOS, visionOS and watchOS 27, has a compact public surface. It consists of the conformance to Apple's Foundation Models provider interface plus four configuration types: `ClaudeLanguageModel`, `ClaudeModel`, `AuthMode` and `ClaudeServerTool`. `ClaudeLanguageModel` is the entry point passed to the session, and `ClaudeModel` values such as `.sonnet5` identify the model. The credential is set with `auth:` and server-side tools with `serverTools:`.

```swift
let model = ClaudeLanguageModel(
  name: .sonnet5,
  auth: .appAttest(clientID: "clid_..."),
  serverTools: [.webSearch(maxUses: 5)]
)
let session = LanguageModelSession(model: model)
```

From there, `respond(to:)`, streaming, guided generation and tool calling use the session API his team knows. The APIs may change before general availability.